# Troubleshooting: getting the MCP Inspector running

These entries cover the MCP Inspector, the browser-based debugging tool included with the Python SDK for the Model Context Protocol (MCP).

**I am not sure I launched it correctly.**
Activate the project's Python environment first, using the command in the project's README. Then start the inspector by passing it the server file:

```
mcp dev mcp_server.py
```

**The command ran, but nothing opened in my browser.**
The inspector may not open on its own. The command prints a local URL starting with `http://127.0.0.1:6274`. Copy that printed URL in full and load it in a browser yourself.

**The page loaded, but my server is listed as "Disconnected".**
Loading the page is not the last step. In version 2 of the inspector, the server's card carries a switch, and turning it on starts the server and connects to it. The status reads "Connected" afterwards.

**There is no Tools tab.**
Check the connection status. Version 2 shows the Tools, Prompts, and Resources tabs once it is connected to the server, and not before. Turn on the switch on the server's card and look again.

**A video or screenshot shows a "Run Tool" button that I cannot find.**
That material shows version 1, whose interface looks different from version 2. The button that runs a tool is labelled "Run Tool" in version 1 and "Execute Tool" in version 2.